Some jobs need to run on a timer even when your laptop is shut. Claude Code handles these with a cloud scheduled task, which you create by running `/schedule` in the CLI. Sign in with a claude.ai account for this, because the feature needs that login rather than an API key. Before walking away from the task, guard the `main` branch with a GitHub branch rule it has no way to bypass, and observe a new task's first few runs before relying on it with nobody watching.